**I got a response back from Claude in C#, and I assumed the items in `response.Content` were text blocks. How do I actually get at the words?**

Each item is a `ContentBlock`, which the Anthropic C# SDK defines as a union wrapper: one type that holds any of several block variants. Its `.Value` property unwraps it to the variant object, and LINQ's `OfType<T>` then keeps the kind you want. For a `response` from `client.Messages.Create`:

```csharp
foreach (var text in response.Content.Select(b => b.Value).OfType<TextBlock>())
{
    Console.WriteLine(text.Text);
}
```

Thinking blocks come out the same way, with `.Select(b => b.Value).OfType<ThinkingBlock>()`. Both block types are in `Anthropic.Models.Messages`. Add `using System.Linq;` if your project doesn't enable `ImplicitUsings`.